**`anthropic-beta` and `anthropic-version` values in Get Agent examples**

`anthropic-beta: managed-agents-2026-04-01` and `anthropic-version: 2026-10-21` are the two headers common to three curl examples for Get Agent, the beta Managed Agents endpoint that retrieves an agent by ID. Those examples cover the Claude API, Claude Platform on AWS and Google Cloud (Anthropic managed).

```bash
-H 'anthropic-version: 2026-10-21' \
-H 'anthropic-beta: managed-agents-2026-04-01'
```